**How do I get zero data retention on Claude Models on Google Cloud (Anthropic managed)? Once it's in place, is every model covered?**

Contact your Anthropic account representative to request zero data retention (ZDR). Make the request for this specific organization, because a ZDR arrangement held by another Anthropic organization doesn't carry over to the one you use for Claude Models on Google Cloud (Anthropic managed).

Coverage isn't guaranteed for every model. Models that Anthropic classifies as Covered Models, a group that includes Claude Opus 5.6, require 30-day data retention unless your organization qualifies to use them under ZDR. An arrangement can therefore be in place while Claude Opus 5.6 still carries its 30-day requirement.